Contract-Factory — Sociétés & SIREN, a Claude marketplace plugin built on France's National Business Register (RNE), can search for a French company either by its name or by its SIREN number. It can then return the company's full profile. That profile covers the legal name, the legal form, the share capital, the registered office, the APE/NAF activity code, the directors, and whether the company is active or struck off.